**Fresh `ModeAgent`, first message sent. Is orchestration already active, and what reminders does Claude get afterward?**

It is active from the start. In Anthropic's Python orchestration mode example for the Claude API, the constructor signature is `__init__(self, model: str, mode_on: bool = True)`, so `ModeAgent(MODEL)` begins with the mode on. The first user turn is followed by `MODE_ENTER`, the full mode text, sent as a mid-conversation system message (a feature limited to supporting models and platforms). Later turns get only the one-line `MODE_REFRESH`, and only when enough user turns have passed since the last reminder:

```python
elif self._turns_since_reminder >= TURNS_BETWEEN_REFRESHERS:
    self._turns_since_reminder = 0
    due.append({"role": "system", "content": MODE_REFRESH})
```

Turns in between carry no mode message. Pass `mode_on=False` to start with the mode off.